**Organizations with a Business Associate Agreement need a checkbox**

If your organization has a Business Associate Agreement (BAA), a scripted attach of your Google Cloud Storage bucket may not go through. Enterprise Frontier Safeguards (EFS), in beta on Claude Platform, then has to be turned on in the Claude Console, with the checkbox about protected health information selected. The Admin API signals this situation by failing the attach request with the error code `baa_confirmation_required`.